**Does the Zoom plugin's Electron reference for the Meeting SDK only cover joining meetings, or does it go further?**

It goes further than meeting features. The Electron API Reference file belongs to the Meeting SDK skill of the partner-built Zoom plugin, a Claude plugin for planning, building, and debugging Zoom integrations, in Anthropic's knowledge-work-plugins GitHub repository. According to that file, its reference set includes module docs for five areas: auth and SDK bootstrap; meeting service and feature controllers; settings controllers; raw data and advanced modules; and generated JS wrapper documentation. Meeting service and feature controllers are therefore one area of five. The file's path in the repository is `partner-built/zoom-plugin/skills/meeting-sdk/electron/references/electron-reference.md`.